**Claude Tag counts in the Get Activity Summaries endpoint**

Get Activity Summaries (`GET /v1/organizations/analytics/summaries`) is a Claude API endpoint that returns one organization-wide activity record per day. It is available to organizations on a Claude Enterprise plan and requires an API key with the `read:analytics` scope. Three optional fields in each record describe Claude Tag, and they behave differently from the fields around them.

Each of the three gives a number of Slack users active in Claude Tag. `claude_tag_daily_active_user_count` covers the requested day, `claude_tag_weekly_active_user_count` covers the 7-day rolling window, and `claude_tag_monthly_active_user_count` covers the 28-day rolling window. That monthly window is two days shorter than the 30-day window behind `office_agent_monthly_active_user_count` (Claude in Office) and `science_monthly_active_user_count` (Claude Science).

The unit being counted is the distinct Slack user. A person who has never linked a Claude account is still included. A Claude Tag figure can therefore be larger than `daily_active_user_count`, the number of users with token consumption that day, and larger than `assigned_seat_count`, the number of seats assigned to members.

Unlinked users also explain one of the cases in which the fields are null. When the series is scoped to an RBAC (role-based access control) group with `filter[]=rbac_group_id:{id}`, all three Claude Tag fields come back null, since a Slack user without a linked account belongs to no group. Two other cases produce null as well: a day with no measured value, and a request for which Claude Tag data cannot be read. On deployments that do not offer Claude Tag reporting, the fields are left out of the response.